Turning a working non-streaming Claude API request into a streaming one takes a change of method in the Anthropic Ruby SDK. Adding `stream: true` to an existing `client.messages.create` call looks like the smallest edit, but Ruby then raises `ArgumentError`. The correct edit leaves that flag out and swaps `create` for `stream`, so that the request goes through `client.messages.stream` on the SDK client.

```ruby
stream = client.messages.stream(
  model: :"claude-opus-5-6",
  max_tokens: 64000,
  messages: [{ role: "user", content: "Describe a lighthouse at dusk" }]
)

stream.text.each { |text| print(text) }
```